Loading the computer or browser toolset on demand through tool search in the Claude Messages API takes two things. First, the request includes a non-deferred tool search tool, which is the only way that a fully deferred toolset can be surfaced. Second, every enabled member carries a matching setting in `configs`, since the toolset expands as a single definition. That setting is `defer_loading`. Placing it on the toolset entry, or giving enabled members differing values, gets the request rejected with `invalid_request_error`.